# Code review: a Python report row for Claude Academy enrollments

This Python function turns one enrollment, already parsed from the Admin API's `GET /v1/organizations/academy/enrollments` response, into a report row for a Claude Enterprise organization.

```python
def row(e):
    done = e["status"]["type"] not in ("enrolled", "in_progress")
    return {
        "who": e["actor"]["email_address"].lower(),
        "course": e["course_title"].upper(),
        "done": done,
        "done_at": e["status"]["completed_at"],
        "last_active": e["updated_at"],
    }
```

**The completion test is inverted.** It marks `withdrawn` as done, along with any status that Anthropic adds later. Only `completed` means finished, and an unrecognized status should be treated as not completed.

**`completed_at` is often absent.** Only a `completed` status has the key, and its value is `null` when the date isn't known.

**The actor is assumed to be a member with an email address.** `email_address` and `user_id` exist only for `user_actor`, other types can be added, and the address is `null` without a verified email. Prefer `user_id`, which List members also returns.

**`course_title` can be `null`.** That happens when the course isn't offered to your organization, so fall back to `course_id`.

**`last_active` is misleading.** Working through lessons doesn't move `updated_at` unless the status changes. Enrollments also carry no scores, quiz attempts, time spent or lesson progress, so drop the column.

```python
def row(e):
    actor, status = e["actor"], e["status"]
    is_member = actor["type"] == "user_actor"
    return {
        "who": actor["user_id"] if is_member else None,
        "course": e["course_title"] or e["course_id"],
        "done": status["type"] == "completed",
        "done_at": status.get("completed_at"),
        "has_badge": e["badge_issued_at"] is not None,
    }
```

The added badge column relies on `badge_issued_at` being `null` for a member who doesn't have the course's badge.